**Q: I've built ML systems for years, and a loop that sends test cases to Claude and stores the results seems like a toy. Don't real eval systems need far more machinery?**

That simple loop is most of the job. A pipeline that runs a dataset through Claude and collects structured results is the foundation of most AI evaluation systems, and it covers the majority of what an eval pipeline does. The Claude Academy course "Building with the Claude API" builds it from three short Python functions: `run_prompt`, `run_test_case` and `run_eval`.

The complexity comes in the details, in three areas: better prompts, sophisticated grading and performance optimizations. In the course's first version, grading is the major missing piece, since the score is hardcoded to 10 and needs actual evaluation logic in its place.